**Tracking edits to a list of job numbers**

A construction firm labels its Claude projects with job numbers chosen from an approved list. The project coordinator has been comparing screenshots each week to see whether that list grew or shrank. The Compliance API already logs such edits. The label is a tag key for Claude projects, and `GET /v1/compliance/activities` returns a `claude_project_tag_key_values_updated` activity when values are added to its accepted list, put back on it, or archived from it.

```
GET /v1/compliance/activities?activity_types[]=claude_project_tag_key_values_updated
```

Each record names the key in `claude_project_tag_key_id`, a tagged ID such as "tkey_01Ab...". Three numbers describe the edit: `added_count` for new values, `archived_count` for values archived from the list, and `unarchived_count` for archived values that were restored. These fields are counts, so they show how many values moved in each direction.